Anthropic's `unit-economics` skill, found in the private-equity plugin of the anthropics/financial-services repository, is organized as a workflow of five steps. Step 1 identifies the target's business model. Step 2 computes the core metrics, which cover revenue quality, customer economics, retention and expansion, cohorts and margins. Step 3 compares those metrics to benchmarks. Step 4 synthesizes them into a revenue quality score, and Step 5 produces the output.